Obinna set the folder for Claude's saved replies in the shell where his test script runs. The process serving sessions, however, is launched by systemd, and the folder stays empty with no error anywhere.

In the test setup for Claude Code self-hosted environments (public beta, Team and Enterprise plans), `E2E_REPLY_DIR` names the directory where the capture Stop hook writes replies, and it must be exported to the runner process. Obinna sets it wherever the runner is started, such as the systemd unit, a pod spec, or a CI step. The test script requires the variable too.

The silence comes from this guard in the hook:

```sh
[ -n "${E2E_REPLY_DIR:-}" ] && [ -d "$E2E_REPLY_DIR" ] || exit 0
```

The hook is a no-op when the variable is unset or the directory doesn't exist, so he also confirms that the directory has been created.